**Q: My understanding is that `ncr-writeup` drafts the customer notice for escaped parts but a human still has to send it. Have I got that right?**

You have. In the Claude for Manufacturing plugin, the escape notification tells a customer that suspect parts reached them, and it falls under the second of the skill's two approval gates. The skill drafts it automatically for speed, the draft is shown, and a person sends it. In the skill's words, "Nothing goes to a customer unattended, ever."

The skill also writes nothing back to the ERP or to the plant's quality system. The nonconformance report (NCR) it produces is a document that the quality owner files.